**I can find the Bundle's `capp_` ID, so I can edit it over the API. Or am I missing an exception?**

There's an exception. Some Claude Tag Bundles, the containers that hold things like credentials for outside services, change only in claude.ai. The Claude Tag API (beta, Claude Enterprise organizations only) can't change them. One member of that group is the Bundle that a Claude Tag on-call setup attaches.

If your automation walks through Bundles to add, rotate or remove credentials, don't assume each one accepts changes, and make edits to these Bundles in claude.ai. This limit applies to a whole Bundle. It is separate from read-only credentials, which are individual credentials that the API can't update or delete.